**Code-help reply: "My travel-planning chat freezes while fares are looked up"**

Thanks for the description of your client. Your Claude Managed Agents session was created with async tools, so the agent can answer messages while tool calls run. The freeze comes from three choices in your own code.

First, the fare lookup runs inside the loop that reads the event stream. For as long as it takes, no other event is read. Move slow tools to the background and let the loop carry on. After that change two lookups can overlap, so put a guard, such as a lock, around the itinerary object that both of them edit.

Second, the text box is read by that same loop, and messages are held until open calls finish. Read the user's input outside the loop, and pass each message to `events.send` as soon as it is entered. Open calls are no reason to hold it.

Third, you wait until the flight, hotel and car calls have all appeared and then reply to them together. The server can withhold a call until you answer others, so the third call may be waiting on your replies to the first two. Handle each call as its event arrives. You can reply in any order, and the session does not have to be idle.

One part of your loop should stay as written. It keeps reading at a `requires_action` idle and exits at every other idle, which is the correct stop condition with or without async tools. Only stop using an idle as the cue for answering calls.